**`BetaManagedAgentsMemoryVersion`**

`BetaManagedAgentsMemoryVersion` is the object that the Claude API returns from the beta endpoint Redact a Memory Version (`POST /v1/memory_stores/{memory_store_id}/memory_versions/{memory_version_id}/redact`). It represents one entry in a memory's history. Each such entry covers a single change to the memory and also records who made that change. The object does not stand for the whole history: one object corresponds to one version.